Advisors often don't remember which systems they have connected. If an advisor says "Orion isn't hooked up" at the start of a portfolio review, Claude's instruction is still to look for Orion's tools, and for those of every other system the review reads, before calling anything unconnected. Should the tools not turn up, the gap is reported as what Claude found when it looked, never as what the advisor told it. The rule comes from the portfolio-rebalance-review skill that Anthropic ships in its Claude for Financial Advisors plugin.